# FAQ: a newly linked customer whose requests are refused

These answers cover linked billing, a beta feature of the Claude API in which a customer links their Claude organization to your OAuth app and pays for requests billed to their user profile.

**Does a successful link mean that the customer can be billed?**
No. The organization must pay Anthropic directly. Some organizations billed through a cloud marketplace are able to link, and every request you then bill to them returns `403 user_profile_not_billable`.

**Can I look up how their organization pays?**
You have no view of its status. Ask the customer how their organization pays for its Claude API usage.

**The organization is brand new. Why a `403` and not a `402`?**
Linking can happen before billing is set up, and until it is, the error is `403 user_profile_not_billable`. The out-of-credit error, `402 linked_organization_spend_limit_reached`, goes to an organization that has billing in place but no credit. Buying credits on the Billing page in the Claude Console is the remedy.

**They just bought credits and it still fails. What now?**
A purchase may need some time to apply. Either error can appear during that period, so send the request again later.

**Why can't they raise their cap for my app past $50 USD?**
That is the maximum while your app isn't live. Once requests are refused at $50 USD, they stay refused until the next month starts, measured in UTC.

**When should I contact Anthropic?**
Escalate when the customer shows as **Linked**, your request is correct, and `user_profile_not_billable` continues, since the cause may be visible only to Anthropic. Give Anthropic support, or your account team if you have one, the ID of a refused request. It's in the `request-id` header on `/v1/messages` and in `x-request-id` on `/v1/chat/completions`.